**Q: Once several sub-agent outputs are merged into one blob, how can you tell which PDF a number came from?**

In "Using Haiku as a sub-agent" (Claude Cookbook, published March 13, 2024), every extraction stays inside its own XML-style tag, labeled by quarter. A sub-agent is a Claude Haiku 5.5 call that extracts information from an earnings PDF, and its result shows up in the combined output in this form:

```
<info quarter="Q1">...</info>
```

The `quarter` attribute names the period, and the extracted text sits between the opening and closing `info` tags. In the recipe's sample run, the extract of Apple's Q1 FY2023 statement begins right after `<info quarter="Q1">` and ends at `</info>`. The labeled extracts together are what Claude Opus 5.5 receives when it answers the question.